Ines has used Claude Code on the same logistics repository for months, and she wonders how much of what Claude has noted about her work is present when a new session opens. The answer lies in auto memory, the notes Claude writes for itself, and in its index file, `MEMORY.md`.

While auto memory is on, Claude Code loads the beginning of `MEMORY.md` at session start: the first 200 lines or the first 25KB, whichever limit is reached first. To keep the index short, Claude moves detailed notes out of `MEMORY.md` and into separate topic files in the same memory directory, such as `user_role.md` or `feedback_testing.md`. The index holds one line per memory, and Claude uses it to track what is stored where.